Priya, who manages security sign-offs for a floor-plan design tool, changed her surname and got a new work address. The approved-editors list was updated to match, and now a search through older records flags her earlier edits as coming from a stranger.

The list is keyed on the wrong field. In Security posture activities from the Compliance API Activity Feed, `actor.email_address` is the address the person had when the activity was recorded, so her older activities carry the old one. Key the allowlist on `actor.user_id` instead, and keep those values in the security information and event management (SIEM) system:

```sql
type == "org_security_control_attestation_updated"
AND actor.type != "system_actor"
AND NOT (actor.type == "user_actor" AND actor.user_id IN allowed_user_ids)
```

`allowed_user_ids` is your own list of the people who manage attestations, meaning the statements recorded about security controls.